While testing a mobile racing game, a QA engineer saves screenshots as JPEG files and asks Claude Opus 5.6 about them from a terminal. The routine so far is to encode each file by hand and paste an enormous string into the request.

The `ant` CLI does the encoding itself. In the YAML given to `ant messages create`, an `@` prefix on a file path auto-encodes a binary file as base64. Put the prefixed path in the `data` field of a `base64` image source:

```bash
ant messages create <<'YAML'
model: claude-opus-5-6
max_tokens: 1024
messages:
  - role: user
    content:
      - type: image
        source:
          type: base64
          media_type: image/jpeg
          data: "@./vision-example.jpg"
      - type: text
        text: What is in the above image?
YAML
```

The engineer replaces `./vision-example.jpg` with the screenshot's path. The `media_type` line stays in the request and names the file's format.